A property management startup has an agent that fills in web listing forms purely by pointing at positions in screenshots. The developer wishes it could refer to "the rent field" as an element and read a page's text directly.

The browser use tool on Claude Platform (`browser_toolset_20260801`) offers that. It is a toolset, meaning one entry in the Claude API's `tools` array that contains several member tools. Claude calls page-aware members such as `read_page`, `find`, `form_input` and `get_page_text` alongside clicks and typing. As a result, Claude can act on element references in addition to pixel coordinates, so both ways of targeting the listing form are available. The startup's application drives a browser that it controls and returns screenshots or page state for Claude to work from.